After months of experiments, a language-tutoring app has a pile of old sandbox setups. The developer wants to see them all, stop new runs from starting on a retired one, and remove another entirely.

These setups are environments in Claude Managed Agents (beta), and they persist until archived or deleted. The Python SDK has a method for each job:

```python
# List environments
environments = client.beta.environments.list()

# Retrieve a specific environment
env = client.beta.environments.retrieve(environment.id)

# Archive an environment (read-only, no new sessions)
client.beta.environments.archive(environment.id)

# Delete an environment
client.beta.environments.delete(environment.id)
```

`list()` gives the overview, and `retrieve()` fetches one environment by ID. Archiving suits the retired setup, because the environment becomes read-only and no new sessions can use it. `delete()` is the call for the one that should go away.